To know whether a cached MCP response can still be used, a client notes its own clock reading when the response arrives and adds the millisecond time-to-live that the server sent. Before that moment the response is fresh; from then on it is stale and SHOULD be fetched again on next access. The 2026-07-28 Model Context Protocol specification names the arrival time `t_received` and the time-to-live `ttlMs`, writing the freshness test as:

```
now < t_received + ttlMs
```